Agent definitions for a coworking space's booking assistant are rolled out with the `ant` CLI. The developer hasn't touched the tooling in weeks and is about to run `ant apply` for a small prompt edit. A fetch of the agent shows `always_allow` on custom tools that nobody ever configured that way.

Nobody edited the agent. On December 9, 2026, custom tools in Claude Managed Agents gained permission policies, and API responses started to show `always_allow` on custom tools that have no policy. Because of that response change, the release notes told users to update `ant` before their next `ant apply`. The developer updates the CLI first and applies the prompt edit afterward.

To give a tool an explicit policy, `auto` has the server check each call and `always_ask` lets you approve each one. The application runs only the calls that are allowed.